**Choosing a label you will see again in events**

The label that shows up on Model Context Protocol (MCP) tool events in a session's event stream is one that the developer picked when creating the agent. In Claude Managed Agents (beta), the same string is what an `mcp_toolset` entry puts in `mcp_server_name` to attach itself to a server. It has to be unique within the agent and contain at least 1 and at most 255 characters. That label is the `name` field of the server's entry in `mcp_servers`.